**Our finance team hasn't tried Claude yet, and I assume we'd need a complicated setup before it pays off. Am I right?**

Alice Fong of Anthropic's corporate finance and strategy team says otherwise: "You don't need an elaborate stack." Writing in May 2026, she said she runs almost entirely on Claude Cowork projects, Claude for Excel and the Google Suite Connector. Her advice is to start simple by asking Claude to read a doc and summarize it, then keep pushing the boundaries. She finds Claude most valuable on recurring workflows, including board cycles and monthly reviews, where consistency compounds and project memory gets richer with every pass. If you don't know which Claude surface to use, she suggests asking Claude.